The scheduled-tasks file is one of the things that "Copy to project" (Pro, Max, and Ultra plans) produces from Dispatch, the retired Claude Cowork beta. For each listed task, it records what the task does, when it runs, and which folders it uses. One-time tasks are not listed. The file is a list and nothing more, so having it does not cause the tasks to run.